**One list of settings for tenants and organizations in Claude for Government**

Someone who has learned to manage product settings for a tenant in Claude for Government has nothing new to learn about how the page operates when looking at an organization, and the reverse holds too. Neither level has its own separate catalog of options, because tenant administrators and organization owners work from one shared list of settings. The admin portal page that behaves consistently across these two levels is called Config.